**Authorization in a Claude Desktop bootstrap server**

A bootstrap server, the self-hosted endpoint that returns each Claude Desktop user's configuration, must authorize callers as well as authenticate them. Verifying a token proves who the caller is, not that they're entitled to a configuration, so the server checks the caller's identity claim against the directory before responding. It returns `403` when the token is valid but the caller is not entitled. Do not authorize on `email` or `preferred_username` alone: those claims are mutable and may be absent for guest or external-identity users.